**Listing spend limit increase requests from specific people**

When only certain requesters matter, the Claude API can narrow a list of spend limit increase requests to those people. Requesters are identified by their `user_...` tagged IDs, supplied as an array of strings in the query. On the beta organization endpoint List Spend Limit Increase Requests (`GET /v1/organizations/spend_limit_increase_requests`), the optional parameter that takes these IDs is `actor_ids[]`, with the square brackets as part of its name.